Spans for your requests are exported as soon as there is somewhere to send them, so the work lies in adding an OpenTelemetry destination. Someone holding `roles/claude.admin` does that, choosing between the Admin API and the Claude Console. The feature being set up is API tracing, which was made available on December 15, 2026 for the Anthropic managed version of Claude Models on Google Cloud.